Every number printed in a generated tear sheet has to come from a file on disk, never from what Claude remembers of the earlier conversation. Data written to disk is protected from context degradation in long conversations, so the Word (DOCX) document is filled by reading the intermediate files saved in `/tmp/tear-sheet/`. Treating those files as the single source of truth is labeled a critical rule in the tear-sheet skill of the S&P Global plugin, available in the anthropics/financial-services GitHub repository.